**I assumed the Chrome DevTools plugin for Claude was read-only, so it can look at a page but can't click anything. Is that so?**

No, it acts on pages as well as inspecting them. The Chrome DevTools plugin in the Claude marketplace (chrome-devtools-mcp) automates browser interactions in a live Chrome browser, with tools for clicking, typing, filling forms, uploading files, navigating pages and handling dialogs. One example prompt from its listing shows this kind of action: "Open my app at localhost:3000 and click the login button". That request combines navigating to a page with clicking an element on it.